The `file` argument of `client.files.upload` in the Anthropic Python SDK is a three-item tuple: filename, binary file object and media type. The call stores the image with Claude's Files API and returns an object whose `.id` attribute becomes the `file_id` of an image block. File sources are unavailable on Amazon Bedrock and Claude Models on Google Cloud (Google managed).

```python
client = anthropic.Anthropic()

with open("vision-example.jpg", "rb") as f:
    file_upload = client.files.upload(file=("vision-example.jpg", f, "image/jpeg"))

image_block = {
    "type": "image",
    "source": {"type": "file", "file_id": file_upload.id},
}
```